**How failed weather requests become `null` in the TypeScript MCP quickstart**

A failed call to the National Weather Service API yields `null` in the TypeScript Model Context Protocol (MCP) weather server. The `fetch` runs inside a `try` block with `signal: AbortSignal.timeout(30_000)`, and a response that isn't OK triggers a thrown error. The `catch` block records the problem with `console.error`, keeping it on stderr and away from a STDIO server's stdout.

```typescript
try {
  const response = await fetch(url, {
    headers,
    signal: AbortSignal.timeout(30_000),
  });
  if (!response.ok) {
    throw new Error(`HTTP error! status: ${response.status}`);
  }
  return (await response.json()) as T;
} catch (error) {
  console.error("Error making NWS request:", error);
  return null;
}
```

Here `headers` carries the `User-Agent` and `Accept` values. This logic forms the core of `makeNWSRequest<T>(url: string): Promise<T | null>`.